# Code Review: An Approval Change That Sends Too Little

**Context:** Claude Managed Agents (beta) on Amazon Bedrock. The pull request aims to make a toolset's calls wait for human approval. It reads the agent, changes the toolset's default permission policy, and sends an update. The only edited fragment of the toolset is this:

```json
"default_config": {
  "permission_policy": {"type": "always_ask"}
}
```

The script sends back most of the per-tool `configs` entries exactly as it read them. It strips out the entries that disable tools, on the theory that they have nothing to do with approval.

**Comment 1: the echoed entries keep their old policy.** A `configs` entry that is read and returned holds on to its policy, even when the toolset's policy changes in the same request. An entry's policy also takes priority over the toolset's. Any entry that showed another policy will go on using it. Please set `{"type": "always_ask"}` on each of those entries.

**Comment 2: the stripped entries are lost.** Updating an agent replaces its `tools`, so the request has to contain everything we want to retain. An entry missing from the toolset we send is dropped, and its tool falls back to the toolset's settings. Those settings include whether the tool is enabled, so a tool that we had turned off can come back on. Please restore these entries.

**Comment 3: new entries behave differently.** If a later change adds an entry with no policy, that entry is saved with the toolset's policy from the request that carries it. With the fragment above, that would be `always_ask`. Afterward it is a stored value, and it persists when read and sent back.